# Worked example: matching tasks in a large matter to LawY tools

Suppose a lawyer keeps a large legal matter in LawY and has added the LawY plugin from the Claude marketplace. The plugin lets her work with her LawY matters and documents directly from within Claude, using tools supplied by the LawY MCP server. The example pairs each of her tasks with the tools whose names fit it.

**Seeing what is there.** She first wants an overview. The listing tools are `list_granted_matters`, `list_granted_folders` and `list_granted_documents`, one for each kind of item.

**Finding a passage.** Next she looks for material on a contract's termination. The search tool is `search_granted_documents`. LawY's marketplace listing states that document content is indexed for both keyword and meaning-based search, and it says that this helps users locate relevant information and work more efficiently when matters are large.

**Reading a result.** To go through a document that turned up, she has two reading tools available: `read_document_text` and `read_original_document`.

**Adding and revising.** When she has a new document for the matter, the relevant names are `add_document` and `request_document_upload`. For a change to a document that the matter already holds, the server offers `update_existing_document`.

**Tidying up.** Finally she wants the termination material kept together. `create_folder` is the tool named for making a folder, and `move_document` is the one named for moving a document.